`self_hosted` is one of the environment types in Claude Managed Agents, which is in beta. When an environment uses it, the `config` object holds the type and nothing else:

```json
{"type": "self_hosted"}
```

The `networking` setting does not apply to this type, and neither does `packages`. Environments are created with `POST /v1/environments`, a Managed Agents endpoint that requires the header `anthropic-beta: managed-agents-2026-04-01`.